**Finding the three items you use among dozens**

Over a month of Code sessions in Claude Desktop, a data analyst has had Claude produce many charts and small tools. She returns to only three of them, and she keeps their names on a sticky note so she can hunt for them.

Pinned artifacts replace the sticky note. Artifacts are the pieces of content Claude generates, and they are listed in a gallery. Claude Desktop v1.21459.0, released on 2026-07-14, added the ability in Code to pin an artifact from either of two places: the gallery or the artifact viewer. The same release added a gallery filter that shows only pinned artifacts. She pins each of the three, either while browsing the gallery or while one is open in the viewer, and then filters the gallery to her pinned artifacts.